A learner who wants one course covering files in requests, answers tied to their sources, request counting, caching and batching, and agent context limits can find all four subjects in a single Claude Academy course. Each subject is its own module: "Put a file in a request", "Answers that point to their sources", "Count, cache, and batch", and "Keep an agent inside its context window". A single 10-minute quiz closes the lessons, with a completion badge up next. The course is titled "Give Claude the right context".